One acceptance can serve a whole group of Claude organizations, provided they are linked in the Verification Portal. It has to happen in an organization on the Claude API, and it leaves out two kinds of linked organization: those that are HIPAA-ready and those not set to **Customer use**. Whether a cloud-platform organization has that setting is something to have your Anthropic account team verify. The agreement accepted this way is the Platform Zero Data Retention terms.